**Returning a Claude Enterprise member to their inherited spend limit**

When a member no longer needs a personal cap and should follow the seat-tier, group, or organization default again, delete their override. The Claude Enterprise Admin API (public beta; Enterprise plans with usage credits enabled) does this with `DELETE /v1/organizations/spend_limits/{spend_limit_id}` and a `write:spend_limits` key. Success yields an object of type `spend_limit_deleted` with the `spl_` ID. The defaults themselves can't be removed this way, and trying produces a 400 reading "Only per-user spend limits can be deleted via this endpoint."

```bash
curl -X DELETE "https://api.anthropic.com/v1/organizations/spend_limits/spl_01RsTuVwXyZaBcDeFgHiJk" \
-H "x-api-key: $ANTHROPIC_ADMIN_KEY"
```